HIPAA readiness is available on both of the routes that Anthropic offers organizations, whether they want to build Claude into their own products or deploy it to their workforce. Each route involves a business associate agreement (BAA). Building through the Claude API is done on the Claude Platform, while workforce deployment is done through Claude Enterprise, and Anthropic offers a HIPAA-ready option for each of the two.